**Asking for configuration when a Claude Code plugin is enabled**

A Claude Code plugin that needs configuration values can prompt the user for them at enable time. Any value flagged `sensitive: true` was kept in the keychain for macOS users and in a protected credentials file for users on other platforms. This came with Claude Code 2.1.83 on March 25, 2026, which opened plugin options, `manifest.userConfig`, to external use.